**`client.beta().skills().delete(...)` in the Anthropic Java SDK**

This method of the beta Skills service deletes a Skill. Its behavior changed in Anthropic Java SDK 2.59.0 (2026-08-27): the call began removing the Skill together with all of its versions. Before that release it refused for as long as any version existed. The return type changed at the same time, from `SkillDeleteResponse` to `BetaDeletedSkill`.

```java
BetaDeletedSkill deleted = client.beta().skills().delete(...);
```